**My integration test asserts that `claude-opus-5-6` returns some narration ahead of each `wait` call. It's flaky. Is the assertion wrong?**

Yes, remove it. With async tools on Claude's Messages API, Claude calls the `wait` tool when it has nothing else to do or say until a running call returns a result. What Claude writes before that call doesn't always reach your application as a `text` block, so a test against `claude-opus-5-6` can't require one.

Assert on the call itself: a `stop_reason` of `tool_use` and a `tool_use` block named `wait`. Production code should also handle a response with no `text` block and answer the wait call as usual. Your application tracks the running calls, so it can build a status line from its own records.